`/reload-plugins` in Claude Code reloads every active plugin and reports the result on a single summary line:

```text
Reloaded: N plugins · N skills · N agents · N hooks · N plugin MCP servers · N plugin LSP servers
```

A session that has no interactive terminal gets the same line minus the plugin MCP server count. Should any plugin fail to load, the summary gains the text `N errors during load. Run /plugin for details.`